`client.beta.organization.claude_tag` is the Python SDK namespace for the Slack operations of the Claude Tag API (beta, Claude Enterprise organizations only). Under it, `slack_channels.list` finds channels, `slack_channels.update` changes one channel, and `slack_workspaces.update` changes one workspace. Each update method receives the object's ID first, then a `settings` dictionary with keys such as `enabled`, `instructions` or `guest_policy`.

```python
client = anthropic.Anthropic()

channel = client.beta.organization.claude_tag.slack_channels.update(
    "slch_011CZkZmRt4vNq8sHbYw2KdX",
    settings={"enabled": False},
)
```